`overloaded_error` is the error type that accompanies HTTP status 529 on the Claude API. It reports that the API is temporarily overloaded, and it belongs to the retryable errors, so a client may send the same request again. This sets 529 apart from a status such as 400 `invalid_request_error`, which is not retryable because the request's format or parameters are invalid.